**Six ways authentication can fail, each with a test**

A duplicate email, a malformed email and a weak password can stop a registration. An unknown email or a wrong password can stop a login, and a JWT token can be past its expiry. All six failures have tests, alongside tests for the successful paths, in `tests/test_auth_system.py`, the sample suite that Anthropic's guide "Scaling agentic coding across your organization" uses to demonstrate test-driven development with Claude Code.